# Worked example: the token clock in an overnight batch

A publishing team sends 400 long chapter drafts to `claude-opus-5-6` through the Claude API's Message Batches API. Every request has Resumable Messages turned on. This beta feature (header `resumption-2026-10-08`) lets an unfinished turn be continued later with a resumption token.

**Monday, 10:00.** The response for chapter 57 completes, but Claude hasn't finished the turn: this one request has paused. The batch as a whole never pauses, and the remaining chapters go on processing. The token for chapter 57 lasts 24 hours, counted from this moment.

**Tuesday, 06:00.** The batch ends and the team reads the results. For every `succeeded` result, their script inspects the message's `stop_details`. Chapter 57 contains this:

```json
{
  "stop_details": {
    "resumption": { "type": "available", "token": "Er0BCkYIBxgC..." }
  }
}
```

A `resumption` object whose `type` is `available` marks a paused request, and `token` is the value to send back. Twenty of the token's 24 hours are already spent, so it expires at 10:00 on Tuesday, only four hours after the batch ended.

**Tuesday, 06:05.** The script creates a second batch right away, with the token in chapter 57's request. That request is not streamed, since batches have no streaming support.

**Tuesday, 13:00.** The second batch is still running, three hours past the token's expiry. Nothing is lost, because validity is required only at the moment the new batch is created, and the token was still good at 06:05.

When the second batch ends, the script runs the same check. If chapter 57 paused again, its new token goes into a third batch, and the cycle goes on until the turn ends.